Creating a task in Zoom is associated with just one of the two classic write scopes for tasks. In the OAuth scope list carried by the partner-built Zoom plugin for Claude in Anthropic's knowledge-work-plugins repository, "Update task fields" appears under both scopes, but "Create a new task" is absent from `tasks:write:admin`. The scope that lists it, under the description "Update or trash tasks", is `tasks:write`.